A developer who wants to get rid of a Skill through the Claude API sends an HTTP request with the `DELETE` method to the path `/v1/skills/`, followed by that Skill's ID. For a Skill identified as `skill_01JAbcdefghijklmnopqrstuvw`, the request line reads:

```
DELETE /v1/skills/skill_01JAbcdefghijklmnopqrstuvw
```

This operation is called Delete Skill, and its general form is `DELETE /v1/skills/{skill_id}`.